**How an Agent Skill should name the tools and packages it depends on**

An Agent Skill is a directory of instructions, scripts and reference files that Claude loads when a task calls for it, with a `SKILL.md` file at its center. Instructions in a Skill often lean on things outside the Skill, and two kinds need precise wording: tools served over MCP (Model Context Protocol) and software packages.

An MCP tool lives inside a named MCP server. A Skill should always write the fully qualified name, which joins the two with a colon in the form `ServerName:tool_name`:

```markdown
Use the BigQuery:bigquery_schema tool to retrieve table schemas.
Use the GitHub:create_issue tool to create issues.
```

In these lines `BigQuery` and `GitHub` identify servers, while `bigquery_schema` and `create_issue` identify tools that those servers provide. The qualified form prevents "tool not found" errors. Dropping the prefix risks Claude failing to locate the tool, and that risk is greater when several MCP servers are available.

Packages call for the same explicitness. A sentence such as "Use the pdf library to process the file" presumes the library is already present. The better version states the dependency and shows its use in Python:

````markdown
Install required package: `pip install pypdf`

Then use it:
```python
from pypdf import PdfReader
reader = PdfReader("file.pdf")
```
````

Required packages belong in the Skill's instructions, and the author should verify that each one is available. Verification matters because platforms differ: on claude.ai a Skill can install packages from npm and PyPI, whereas on the Claude API the code execution environment has no network access and no runtime package installation.